`directory_connector_id` is the string path parameter of Approve Connector Request, a beta Claude Admin API endpoint for Claude Enterprise organizations. It holds the ID of the connector's listing in the connector directory, which is prefixed `mcpd_`. The same ID appears as `directory_connector.id` on Connector Requests and on Connector Request Blocks, the objects that stop members from asking for a connector.

```http
POST /v1/organizations/connector_requests/{directory_connector_id}/approve
```